**Questions and answers: fitting the Anthropic C# SDK into a .NET chat application**

*Can the Claude client work with libraries built on Microsoft's AI abstractions?*

Yes. The Anthropic C# SDK implements `IChatClient`, the interface defined in `Microsoft.Extensions.AI.Abstractions`. That makes both `AnthropicClient` and `Anthropic.Services.IBetaService` usable with libraries that integrate with those abstractions.

*What code turns an `AnthropicClient` into an `IChatClient`?*

The `AsIChatClient` method takes a model ID, and the builder chain adds function invocation:

```csharp
using Anthropic;
using Microsoft.Extensions.AI;
using ModelContextProtocol.Client;

AnthropicClient client = new();
IChatClient chatClient = client.AsIChatClient("claude-opus-5-6")
    .AsBuilder()
    .UseFunctionInvocation()
    .Build();
```

*Do tools from an MCP server need converting first?*

No. Tools from the MCP C# SDK, the `ModelContextProtocol` library, can be used directly. Continuing the code above, the tools listed by an `McpClient` go into `ChatOptions`, which is passed to `GetResponseAsync`:

```csharp
McpClient server = await McpClient.CreateAsync(
    new HttpClientTransport(new() { Endpoint = new("https://learn.microsoft.com/api/mcp") }));

ChatOptions options = new() { Tools = [.. await server.ListToolsAsync()] };

Console.WriteLine(await chatClient.GetResponseAsync("Tell me about IChatClient", options));
```

*Another part of the app streams with `client.Messages.CreateStreaming`. What happens if the stream goes quiet?*

After a stream has begun, five minutes without data causes it to fail under the default settings. `StreamIdleTimeout` adjusts that period. It can be set on the `AnthropicClient` or in `WithOptions`, the method that applies temporary settings, and the value `Timeout.InfiniteTimeSpan` means no limit.